# Meeting minutes: long replies from the Claude API release-notes agent

**Topic.** Engineers wait too long for the agent that drafts release notes. Timing shows that most of the wait is long visible output.

**Proposal A: turn on fast mode.** Priya suggested fast mode, the Claude API lever for faster output. Noted that it costs more. The group agreed to keep it on the list, marked as paid, but behind the changes that shorten the output itself: an output shape, structured outputs, and no commentary between tool calls.

**Proposal B: shorten the output.** Tomas raised two risks. An output shape can cut content the task needs, and a tight template might drop upgrade instructions. The second risk applies because this is an agent: shorter replies change what happens next in the loop. Agreed that the whole eval must run, since the change affects what the model writes across a task.

**Proposal C: switch to a faster model.** Lena asked whether the current model is larger than the task needs. Like fast mode, a model change comes after shortening the output. Two cautions were recorded. A faster model isn't automatically a faster task, and moving to one is a migration. If pursued, model and effort will be swept together on the eval.

**Decisions.**

1. Try Proposal B first, timed beside the current setup in the same run.
2. Revisit A and C afterward, each measured alone against the current setup.
3. No billed run starts until Priya approves a budget.